**The six breakouts**

The Agent SDK Workshop, hands-on material for the Claude Agent SDK for Python, offers six breakouts, which are exercises in assembling an agent for a use case:

- `00-warmup`: the guided demo's briefing task, assembled the breakout way
- `chief-of-staff`: board meeting prep, email drafting, exec briefings
- `customer-support`: ticket triage with KB-grounded responses
- `sre-agent`: incident investigation that correlates deploys, metrics and runbooks
- `account-intelligence`: pre-renewal account review that surfaces hidden churn risks
- `freeform`: a blank canvas for your own use case